Mechanics at a farm-machinery maker troubleshoot tractors with an in-house assistant built on Claude. The product team now wants to open that assistant to the farmers who buy the machines, and the developer expects the protections that Anthropic granted for staff use to carry over.

They don't carry over by default. Enterprise Frontier Safeguards (EFS), which is in beta, is for an organization's internal use only. The exception is a company that Anthropic approves to offer EFS to its customers. Until the manufacturer has that approval, EFS stays with its own internal use and can't be extended to the farmers.

A company that applies through a software vendor's link meets a matching limit: through the vendor, approval covers only internal use, and the application in Anthropic's Verification Portal asks the company to confirm it.